An IT technician at a school has sixty new laptops to tag before term starts. Each one needs a sticker with a code and a number so that it can be matched to the inventory record, and she wonders whether a tool that prints shop price tags is meant for this kind of work too.

It is. The Barcode Generator plugin for Claude includes a component called `barcode-generator`, and its description says to use it when someone needs a barcode, a QR code or a sheet of barcode labels to print. The examples it gives include price labels for a shop or a market stall, inventory or asset stickers, and numbered labels. Her laptop tags fall under asset stickers and numbered labels. She can add the plugin from claude.com/marketplace/plugins/barcode-generator with the Add to Claude link.